Three teams at a car-sharing company have each added request labels to a shared Claude-powered support assistant: one in client setup, one on individual calls, and one in deployment settings. Nobody coordinated spelling or value types. Upgrading the `anthropic` Python SDK from 0.x to 1.x is the point at which these custom headers get checked.

Three strings locate the header maps:

```bash
rg -n -F "default_headers" .
rg -n -F "extra_headers" .
rg -n -F "ANTHROPIC_CUSTOM_HEADERS" .
```

Every map found is examined for two problems. One is duplicate casings, where the same header name appears twice with different capitalization. The other is a header value of type `bytes`. Matches in virtualenvs, build output and vendored code are excluded, and a `default_headers` name used with some other library's client is an unrelated hit that stays unchanged.